When the Claude for M365 chat first opens in a document whose `Office.AutoShowTaskpaneWithDocument` setting (the request for Office to auto-open the Claude task pane) is empty, one of two things happens. Either the add-in writes `true` and the **In this file** switch begins on, or it leaves the value unset, begins with **In this file** off, and still writes `claude.fileId`, the random identifier it uses to recognize the file. An existing value is never overridden by this choice. The user's switch that picks the outcome, on for the first and off for the second, is **In files where you've opened Claude**, under **Auto-open Claude**.